A freelancer quoting a subtitle-translation feature for a film festival copied token rates from an old forum post. The post lists models that the project will not use and says nothing about Claude Haiku 5.5 or Claude Sonnet 5.5, the two candidates for the job.

The Claude Platform Pricing page, at platform.claude.com/docs/en/about-claude/pricing, gives current per-token pricing for every Claude model. The freelancer looks up both candidates there and replaces the forum numbers in the quote.

Two cautions apply to the arithmetic. If the feature uses prompt caching to reuse repeated context, the price of a cache read differs by model, so one figure cannot be carried from one model to another. Per-token rates also do not settle the choice between the two models: that comparison is made on cost per completed task, such as one finished subtitle file.